A Slack org admin at a university has spent ten minutes on the organization-level admin page looking for a way to reinstall Claude, which has gone quiet in every workspace of the school's Enterprise Grid. The button she expects isn't there.

She is looking in the wrong place. On Slack Enterprise Grid, the install option for the Claude app shows up only from inside a workspace. To bring Claude Tag back across the Grid, a Slack org owner or org admin does this:

1. Sign into any one of the Grid's workspaces, rather than the organization-level admin page.
2. Open Claude for Slack at https://claude.com/claude-for-slack.
3. Select **Add to Slack**.
4. Choose **Install to entire organization**.

The existing app stays installed throughout, since installing over the top is what keeps the current settings. A mention of `@Claude` afterwards should get a reaction and a reply.